**Archiving the operator service account stops refreshes**

Changing or archiving your app's operator service account, the one that can bill linked customers from your back end, breaks the renewal of customers' OAuth tokens. Refresh tokens that worked until then are turned away on each attempt, and retries make no difference. If your Linked billing app (Claude Platform OAuth, beta) recently had such a change, the error you will see on those refreshes at `auth.claude.com` is `unauthorized_client`.